**Q: Ugh, my first prompt scored terribly in the eval. Did I break something, or am I just bad at this?**

A low score on an initial prompt is expected, so it is no reason for discouragement. Claude Academy's "Claude with Amazon Bedrock" course shows this with its own example. The naive prompt for athlete meal plans, which asks "What should this person eat?" and lists height, weight, goal and dietary restrictions, averaged only 2.3 out of 10. Its evaluation report covered 50 test cases and showed a 0.0 percent pass rate.

That number is useful because it gives you a clear baseline to improve from. When you apply a prompt engineering technique and evaluate again, you compare the new score with the starting one.